Subframe is a plugin listed in the Claude marketplace for designing and editing user interfaces (UI), and it places a design canvas in the chat for that work. Its marketplace listing calls it "a free Figma alternative." According to the same listing, people can use it to create new designs or redesign existing ones, covering web app screens, mobile app screens, dashboards and websites.